A desktop support technician at a university press is about to replace an editor's laptop. The editor has organized months of Claude Cowork tasks into workspaces, and the technician needs to know whether that material sits on the old machine or somewhere else.

Those workspaces are Cowork projects, and the answer depends on where the sessions run. On Team and Enterprise plans, a Cowork session is either local, running on the user's computer, or in the cloud, running on Anthropic's infrastructure. For local sessions, project data is stored on the user's computer. For sessions in the cloud, projects are saved with the member's Claude account. The technician should ask which kind the editor uses before wiping anything, since project data from local sessions is on the old laptop.